**`tool_result` (TypeScript: `toolResult`) outside the tool runner**

`tool_result`, named `toolResult` in TypeScript, is how a loop you write answers a call to Claude's beta SDK browser or computer toolset. Use it on the instance whose `toolset_name` (TypeScript: `toolsetName`) equals the `toolset_name` on the call. Two more duties come with replacing the tool runner, the SDK's built-in loop. Within each turn, record failed calls separately for each toolset. When you skip a call because of such a failure, answer it with the skip text of that call's own toolset.